**Q: One entry in `tools` says `computer_toolset_20260801`. How many handlers does that commit me to, and how do I tell which one Claude wants?**

The toolset has 17 member tools:

- **Viewing:** `screenshot`, `zoom`, `cursor_position`
- **Clicks:** `left_click`, `right_click`, `middle_click`, `double_click`, `triple_click`
- **Other mouse actions:** `left_click_drag`, `mouse_move`, `left_mouse_down`, `left_mouse_up`, `scroll`
- **Keyboard:** `type`, `key`, `hold_key`
- **Timing:** `wait`

Claude puts the member in the `name` of a `tool_use` block that also carries `"toolset_name": "computer"`. The `input` contains that member's parameters only, and there is no `action` field to read:

```json
{
  "type": "tool_use",
  "id": "toolu_01Ekh3vqB6yTs2mNc4Rw8pLd",
  "name": "cursor_position",
  "toolset_name": "computer",
  "input": {}
}
```